**How do I get rid of a finished background session in Claude Code, and do I lose the conversation?**

You have two ways to delete it. In agent view, the screen that `claude agents` opens to list your background sessions, select the session's row and press `Ctrl+X` twice. From your shell, run:

```bash
claude rm <id>
```

Either way the session disappears from the list, unless Claude Code refuses the deletion, for example because the session's worktree holds unpushed commits. The conversation is not lost: the transcript stays on your machine, and you can reach it through `claude --resume`. Be careful with files, though, because deleting in agent view also removes the git worktree Claude created for the session, uncommitted changes included. Agent view is in research preview, so its shortcuts may change.